A quantitative researcher has inherited a repository of trading logic from a colleague who changed teams. He wants help reviewing it and reworking one module without leaving his terminal.

Claude Code is the Claude product for this. It is a command-line interface for technical teams, including quantitative researchers, data engineers and platform teams building internal tools. It runs in the terminal or an IDE and does agentic coding inside a repo: building, refactoring and testing.

According to Anthropic's guide "Claude for the financial industry," finance firms use Claude Code to write and audit quantitative code, including trading logic and data pipelines under version control. The guide's example task shows the kind of instruction he could give from within the repo: "Refactor this module and run the tests."